An oncologist plans to add gene expression profiling of tumor samples to her NIH-funded trial. She asks whether this brings in another rule about sharing data.

The clinical trial protocol template in Anthropic's clinical-trial-protocol skill (anthropics/healthcare repository) describes the NIH Genomic Data Sharing Policy in the example text of section 10.1.11. By that description, the policy applies to all NIH-funded research that generates large-scale human or non-human genomic data, as well as to the use of these data for subsequent research. The template says large-scale data include genome-wide association studies (GWAS), single nucleotide polymorphism (SNP) arrays, and genome sequence, transcriptomic, epigenomic and gene expression data. Gene expression data are on that list, so if her profiling generates such large-scale data, she keeps the example statement that the study will comply with the policy. The template marks the policy "if applicable" in its list of required policies.